A retail shelf audit tool receives photos in many shapes, and its developer needs to predict the dimensions at which Claude will process each one. A lookup table of common sizes keeps missing cases.

This Python function computes the size the Claude API resizes an image to, before padding. Pass 2576 and 4784 for Claude 4.7 and later models, or 1568 and 1568 for all others.

```python
import math

def resized_size(width, height, max_edge, max_tokens):
    def fits(w, h):
        return (math.ceil(w / 28) * 28 <= max_edge and math.ceil(h / 28) * 28 <= max_edge
                and math.ceil(w / 28) * math.ceil(h / 28) <= max_tokens)
    if fits(width, height):
        return width, height
    if height > width:
        h, w = resized_size(height, width, max_edge, max_tokens)
        return w, h
    aspect = width / height
    lo, hi = 1, width  # lo always fits; hi never fits
    while lo + 1 < hi:
        mid = (lo + hi) // 2
        if fits(mid, max(round(mid / aspect), 1)):
            lo = mid
        else:
            hi = mid
    return lo, max(round(lo / aspect), 1)
```

A photo that already fits is returned unchanged. Portrait photos are swapped to landscape and back, and a binary search finds the largest width that fits.